Kenji is a technical writer checking a draft of release notes for the Claude Agent SDK for Python. Suppose the release holds only two bug fixes and a documentation update. He asks whether the entry still needs every usual heading, some of them empty.

It does not, according to the `generate-changelog` command in the anthropics/claude-agent-sdk-python repository (`.claude/commands/generate-changelog.md`). The command tells Claude to follow the existing format in CHANGELOG.md, with sections like these:

- Breaking Changes (if any)
- New Features
- Bug Fixes
- Documentation
- Internal/Other changes

It then adds, "Include only the sections that are relevant based on the actual changes." For Kenji's release, that leaves Bug Fixes and Documentation. The command also sets the style of the entries, telling Claude to "Write clear, user-focused descriptions."